**Decision guide: skill or command in a new Cowork plugin?**

*Start with a skill.* The create-cowork-plugin skill, part of the cowork-plugin-management plugin in Anthropic's knowledge-work-plugins repository, labels commands as legacy and says to prefer `skills/*/SKILL.md` for new plugins. Its reason is that the Cowork UI now presents commands and skills as a single "Skills" concept.

*Choose a command only for a specific need.* The `commands/` format still works. The skill advises using it only if you specifically need the single-file format with `$ARGUMENTS`/`$1` substitution and inline bash execution. These questions show whether you depend on command syntax:

- Does the task need everything the user typed as one string? `$ARGUMENTS` captures all arguments that way.
- Does it need arguments one at a time? `$1`, `$2` and `$3` capture them by position.
- Does it need output from a shell command as dynamic context? The `!` backtick syntax executes bash inline, as in `` !`git diff --name-only` ``.

Commands also offer `@path`, which includes a file's contents in the command context. Combined with a positional argument it becomes `@$1`.

*If a command is the right fit,* it goes in `commands/command-name.md` as Markdown. YAML frontmatter is optional, and so is each of its four fields. `description` is the brief text shown in `/help` and stays under 60 characters. `allowed-tools` takes a string or an array naming the tools the command can use. `model` overrides the model with `sonnet`, `opus` or `haiku`. `argument-hint` documents the expected arguments for autocomplete.